**Worked Example: A Weak Subject That the Exam Does Not Test**

Suppose a law student in a NextGen Bar Exam jurisdiction runs the `bar-prep-questions` skill from the law-student plugin in Anthropic's claude-for-legal repository.

*Loading.* The skill directs Claude to read the practice profile, `~/.claude/plugins/config/claude-for-legal/law-student/CLAUDE.md`, for jurisdiction, exam format, weak subjects and prep course. If `study-plan.yaml` exists in the same folder, Claude reads it too, for today's scheduled subject and the subtopics still weak. In this example the profile lists Secured Transactions as a weak essay subject.

*The conflict.* Questions are supposed to lean toward weak subjects, but also to stay within the subjects tested on the student's exam. According to the skill, Secured Transactions is among those that NextGen no longer tests independently, along with Trusts & Estates, Family Law and Conflict of Laws. Underlying concepts may appear in integrated "foundational concepts and skills" questions, though not as standalone subjects as on the MEE.

*The flag.* The skill tells Claude to raise the mismatch and gives this wording:

> You listed Secured Transactions as a weak essay subject, but the NextGen Bar Exam doesn't test it as a standalone subject. Do you want to (a) skip it, (b) drill the UCC Article 9 concepts that may appear inside integrated NextGen questions, or (c) drill it anyway because you're curious / auditing the area?

*A disagreement.* Should the student's prep course list the subject differently from the NCBE's current outline, the skill's advice is to go with the NCBE outline and let the prep course know. It ranks verifying format and subject list against that outline as the most important step a student can take, since studying the wrong list is the one error it cannot reverse.